During a planning discussion, Mei, a product manager at a logistics startup, watches her team agree on four follow-up tasks and a change to next month's plan. Usually she leaves the conversation to file everything, and by the time she returns the thread has moved on.

Linear's listing in the Claude Marketplace, where it appears as a product development system "Powered by Claude," calls this capability "Turn conversations into work." The listing says teams can create issues, organize projects, and update plans without switching away from the discussion. In Mei's case, the four follow-ups become issues, they get organized into the right project, and next month's plan is updated, all while she stays in the conversation where the decisions were made.